**Claude Code on my laptop messages my other local sessions fine, but it can't see my cloud session or the one on my desktop. What am I missing?**

Check whether the laptop session is connected to Remote Control. In Claude Code's cross-session messaging, Claude can locate your cloud sessions and your sessions on other machines only when the session doing the looking has a Remote Control connection.

Connecting takes a claude.ai sign-in, along with Remote Control's other requirements. An API key won't do: with API key authentication, messaging stays on one machine. The same limit holds on cloud providers such as Amazon Bedrock and Microsoft Foundry. If you're on a Team or Enterprise plan, Remote Control is also Owner-enabled.